On Monday morning, three teachers at a language school tell Hannah that the assistant in their Slack no longer helps with lesson plans. Every mention returns a reply that begins "Claude Tag has been turned off for your Claude organization". Hannah holds the Owner role in the school's Claude organization.

Claude Tag, which answers `@Claude` mentions in Slack, has an organization-level switch, and an Owner turns it on:

1. Open `claude.ai/admin-settings/claude-tag`.
2. Turn on the **Enable Claude Tag in Slack** switch.
3. Mention `@Claude` in Slack.

If the switch was the problem, the mention now gets a normal reply. Should the message persist, Hannah checks which Claude organization the workspace is paired to. A switch that can't be turned on and shows "Your organization's policy doesn't allow changing this setting." on hover is blocked by a compliance configuration, and an Owner can't turn it on.